**Q: I'm about to write my first slash command for a Claude Code plugin. Is there a short list of the building blocks people reuse?**

Yes. The plugin-dev plugin in the anthropics/claude-plugins-official repository includes a command-development skill, and its file `examples/plugin-commands.md` summarizes seven common patterns for plugin commands:

1. Plugin script execution, for running Node.js scripts that the plugin provides
2. Plugin configuration loading, for reading the plugin's config files
3. Plugin template usage, for generating output from a plugin template
4. Agent invocation, for delegating complex tasks to plugin agents
5. Skill reference, for drawing on a plugin skill's specialized knowledge
6. Input validation, for checking command arguments
7. Resource validation, for verifying that required plugin files exist

The same file also contains ten example commands, such as `commands/complete-review.md`, which combines scripts, agents, skills and a template.